**Q: Surely the API would raise an error if it ignored my fallback models? I'm using message threads and treat "no error" as "fallbacks were attempted".**

That inference isn't safe on every model. On a message thread (Messages API beta, header `message-threads-2026-08-12`) that runs Claude Opus 5.6 or Claude Sonnet 5.6, the API might skip the server-side fallback models silently and return the refusal. You see `stop_reason: "refusal"` and no error, even though `fallbacks` was set.

To have the fallback models tried, send the full conversation in a request without the `thread` field. If the conversation runs through a tool runner that uses a thread, turn the thread off in the runner.